An under-specified eval case leaves a requirement unstated, such as a needed output, a filename or a format. An over-specified case errs the other way: its prompt is a step-by-step recipe, and the model has nothing left to decide. Both are failures of case specification, and both belong in the review of success criteria for an eval that compares Claude models, prompts or configurations.